`environment_id`, `environment_key`, `drain`, `block_ms`, `reclaim_older_than_ms` and `auto_stop` are the six keyword arguments of the Python SDK's work poller for Claude Managed Agents self-hosted environments. Watch the range on `block_ms`: numbers from 1 through 999 are valid, while `None` selects non-blocking polling.

```python
async for work in client.beta.environments.work.poller(
    environment_id=environment_id,
    environment_key=environment_key,
    drain=True,
    block_ms=None,
    reclaim_older_than_ms=2000,
    auto_stop=False,
):
    ...
```

The `client` here is an `anthropic.AsyncAnthropic` instance.